**Checking plan and licenses before a rollout**

A chief operating officer at a boutique advisory firm watched a demo in which Claude pulled company financials and produced a committee memo in Word. Before promising it to her team, she wants to know what the firm must already have.

There are two things to check. First, Claude's investment memo workflow uses capabilities available to Claude Enterprise customers. Second, it depends on financial data connectors, which give Claude access to providers such as Daloopa for SEC filings and fundamental data and S&P Global for market intelligence. Those connectors may require existing subscriptions or licenses with the underlying data providers.

Her practical steps are to confirm that the firm is a Claude Enterprise customer and to review which provider subscriptions or licenses it holds. The team can then set up the connections from the connector library in Claude's settings.